**Questions about rows in Claude Code agent view**

Agent view (research preview, `claude agents`) gives each background session a row with a name, a status and a time.

**Why is a session called `my-app-3f` when I never named it?**
Claude Code v2.1.196 began assigning default names like that to unnamed interactive sessions. They appeared in session listings and in `claude agents --json` output.

**Will a name I choose stick?**
From v2.1.202, yes. Names set on a background session with `Ctrl+R` or `/rename` survived when the supervisor, the service that manages session processes, stopped and restarted the process. Earlier versions went back to the name given at dispatch.

**Does the row keep my session's color?**
Version 2.1.199 made `←` and `/background` pass the `/color` along to the new row. The `←` key itself dropped from two presses, with a footer hint and a confirm, to a single press in v2.1.196.

**Where did the `done/total` count go?**
It was added to row summaries in v2.1.161 for parallel work items, alongside a peek panel that named the longest-running item. Version 2.1.205 put the session's own one-line report in the row instead.

**What does `possibly low memory — free some up and retry` mean?**
On a low-memory host, the process exited before the session finished starting. Rows gained this text in v2.1.199 and previously showed just the exit reason.

**What is a file with an `.orphaned-` suffix?**
It is a transcript that was misread as empty on restart. Version 2.1.196 renamed such transcripts instead of deleting them.